`extensions.worktreeConfig` is a git configuration entry that sparse checkout depends on when Claude Code's `worktree.sparsePaths` setting limits a worktree to listed directories. Git must have it enabled in the repository's shared `.git/config` while a sparse worktree exists. After the last worktree is removed, Claude Code removes the entry, but only if Claude Code was the one that added it.